"We already have a root that signs everything here, so why make another?" The question comes from a developer at a cosmetics brand who is connecting a product-formula MCP server to Claude Enterprise and needs a certificate authority (CA) for the MCP tunnel's proxy.

The company CA must stay out of the deployment. With the "Your own CA" option, the CA's key is stored with the stack, and anyone who can read `data/` on Docker Compose, or the namespace's Secrets on Kubernetes, can read that key.

The fix is a CA created for this tunnel only, in a new, empty directory, which an Owner then helps add to the tunnel. If no CA key at all may sit in the deployment, the "Your own server certificate" option fits: you create a dedicated CA, then issue and renew the server certificate yourself.